The bill for moving data between two cloud regions has jumped, and a platform engineer asks in her team's Slack channel for a picture of what is crossing that link.

The claude-tag-oncall plugin, which holds oncall skills for Claude Tag, defines a chart for this in `references/charts.md`: the ingress/egress graph, which shows what flows in and what flows out. It is intended for a traffic, bandwidth, saturation or cost question at a boundary. The reference gives four examples of a boundary: a region pair, a cluster edge, a load balancer and a third-party API.

Her case is a cost question at a region pair, so it fits this shape. It is one of three fixed oncall figures in the reference, alongside the time chart and the volume graph.